Risk assessment and rebalancing becomes continuous with 24/7 portfolio monitoring, according to Anthropic's financial services guide to building autonomous AI agents. Amazon EventBridge triggers Claude's analysis on market events or client changes, and thousands of scenarios are evaluated using Monte Carlo simulations. Claude explains its recommendations with regard to tax implications, transaction costs and client constraints, which are stored in RDS. Audit trails are maintained in Amazon S3.